Get Tunnel Certificate, the deprecated Claude Admin API endpoint for reading one MCP tunnel certificate, lists two request headers. `anthropic-version` is an optional string. `anthropic-beta` is an array of `AnthropicBeta` values, and existing integrations send `mcp-tunnels-2026-05-19` in it during the migration window:

```
anthropic-version: 2026-10-21
anthropic-beta: mcp-tunnels-2026-05-19
```

The endpoint will be removed after that window; `/v1/tunnels` on the Claude API supersedes it.